Consider a tool that writes product descriptions through the Claude API and needs them all to share one voice and layout. Adding a handful of carefully written sample descriptions to the prompt is one of the most reliable fixes available on current Claude models (Claude 4.6 and later, and Claude Haiku 4.5). Good examples steer format, tone and structure, and they raise both accuracy and consistency. The approach goes by the name few-shot prompting, or multishot prompting.